**Q: We may want Linked billing down the road. Does that affect how I register our server-backed app for signing in with Claude today?**

It points to the same choice that your architecture does: a confidential client. That's the type for any app with a back end, meaning a server that you run, and it's the only type that can add Linked billing.

With a confidential client, your back end authenticates the app in one of two ways. It can send a signed JWT called a client assertion (`private_key_jwt`), which comes from an identity provider such as AWS, Google Cloud, or Kubernetes. Or it can use a client secret that you create in the Claude Console. Signing in with Claude is a beta feature, and its parameters can change.